**`Sandboxing is disabled for the rest of this session`**

This Claude Code message means that Bash sandboxing, which limits where Claude's shell commands write and which hosts they reach, failed to initialize. Claude Code refused the command Claude was trying to run and turned sandboxing off, so Claude's later commands in that session run unsandboxed. Restart Claude Code to retry sandboxing. Turn on the `sandbox.failIfUnavailable` setting if you want Claude Code to refuse sandboxed commands, instead of running them unsandboxed, the next time sandboxing fails.